A backend developer at a design agency uploaded the company's brand rules as a custom skill for Claude, meaning a directory of organization-specific expertise. The rules have since changed on disk, and he needs the call that publishes the revision to the skill that already exists.

In the Anthropic Python SDK, that call is `client.skills.versions.create`:

```python
from anthropic import Anthropic
from anthropic.lib import files_from_dir

client = Anthropic(api_key=API_KEY)

version = client.skills.versions.create(
    skill_id=skill_id,
    files=files_from_dir(skill_path),
)
```

Here `skill_id` identifies the skill that was uploaded earlier, and `skill_path` is the path of the skill's local directory with the edited files. The Skills API is generally available in SDK 2.x, so `client.skills` needs no beta header.